**Profiling spend after the design settles**

Spend profiling has a stated moment in Anthropic's single-agent-loop-kit: it happens once the design has settled. The kit reshapes a multi-agent system by merging subagents, folding them into skills or keeping them as tools, with each change scored on the same eval before and after. For the profiling itself, the kit's `single-agent-loop` skill hands off to an existing command named `/claude-api cost-optimize`.